**The Claude Platform page on Claude Academy**

Claude Academy's page for Claude Platform, found at academy.claude.com/products/platform, opens with a group of courses labeled "Start here". That group holds three courses: Claude Platform 101, Building with the Claude API, and Introduction to Model Context Protocol. Further courses and articles appear below it under a separate heading, "Learn more". Claude Platform itself is Anthropic's offering for building Claude into products.